A build engineer named Tomasz has a Claude Code job in his GitLab pipeline that behaves in a way he cannot explain. He has checked his YAML twice and now wants to ask whoever looks after the integration. His first instinct is to search for an Anthropic contact, since Claude Code is Anthropic's product.

The Claude Code integration for GitLab CI/CD, which is currently in beta, is maintained by GitLab. Support for it runs through a GitLab issue, number 573776 in the gitlab-org/gitlab project:

```text
https://gitlab.com/gitlab-org/gitlab/-/issues/573776
```

That issue is where Tomasz should go for help with Claude Code for GitLab CI/CD.